The Claude Code workspace has its limits checked separately on the Claude API. Ordinarily, reaching a spend limit that an organization set itself produces HTTP 400 with the error type `invalid_request_error`. Claude Code requests that go over the Claude Code workspace's limit can instead receive a 429 response, and that response carries a `retry-after` header.